An administrator at an architecture firm limits staff to a few approved work directories, and he is building a checklist for moving an architect's Claude Desktop on third-party (3P) data to a new workstation by copy. He wants the reference drawings she added to her projects to come along.

In Claude Desktop 20.24353.0 or later, the app can create a `Claude/Projects` folder inside a folder that the administrator lists in `allowedWorkspaceFolders`, and that folder holds the files the user added to projects. A copy has to include it, alongside the application-data directory and the user's Claude files folder. He looks inside each folder listed in `allowedWorkspaceFolders` on the old workstation and copies any `Claude/Projects` folder the app created there to the same path on the new one.